**I'm writing the client loop for programmatic tool calling on the Claude API. What's the reliable test that Claude's code is blocked waiting on me?**

Look at two things: the response's `stop_reason`, and the `caller` field on each `tool_use` block, which records how the tool was called. When Claude's code in the code execution container is paused for your result, `stop_reason` is `"tool_use"` and there is a `tool_use` block whose `caller` names a code execution version. A traditional direct call instead has `"caller": { "type": "direct" }`. A pending programmatic call looks like this:

```json
{
  "type": "tool_use",
  "id": "toolu_def456",
  "name": "query_database",
  "input": { "sql": "<sql>" },
  "caller": {
    "type": "code_execution_20260120",
    "tool_id": "srvtoolu_abc123"
  }
}
```